**Checking converted instrument data for nesting issues**

After instrument data has been mapped into Allotrope Simple Model (ASM) JSON, its nested documents can be checked from the command line. The check takes the converted file, `output.json`, along with `known_good.json` supplied as the `--reference` argument:

```bash
python scripts/validate_asm.py output.json --reference known_good.json
```

That command comes from the Field Classification Guide of the instrument-data-to-allotrope skill (bio-research plugin, anthropics/knowledge-work-plugins), and the tool it runs is the skill's validator, `validate_asm.py`, located in the `scripts` folder.